Claude Opus 4.6's reliable knowledge cutoff is May 2025, meaning its knowledge is most extensive and reliable through that month. Its training data runs further, to August 2025. Every model in the current lineup has a later reliable knowledge cutoff. For Claude Opus 5.6 and Claude Sonnet 5.6 it is October 2026, and for Claude Fable 5.2 and Claude Haiku 5.5 it is June 2026.